Vasara, the Claude marketplace plugin for Lithuanian and EU legal search, lists seven tools whose names refer to projects or insight grids. They are `select-project-or-grid`, `get-project-documents-list`, `get-project-document-content`, `list-project-insight-grids`, `get-insight-grid-snapshot`, `calculate-insight-grid` and `query-insight-grid-cells`. The listing describes the plugin as read-only.